**Q: Is Claude Data an Enterprise-only thing? I'm on Pro.**

It isn't limited to Enterprise. Claude Data, which builds dashboards and other formats from questions about your company's data, is offered on five plans: Pro, Max, Ultra, Team, and Enterprise. Your Pro plan is on that list.

Two of its features are labeled beta. One is certified queries, the official queries that a data team has approved and that Claude can reuse in new dashboards. The other is live sharing, which lets people in your organization see dashboard results that come from your connection to the data source instead of their own.